Suppose a chat product on Microsoft Foundry uses Claude Sonnet 4.6 and needs old turns summarized automatically as tokens pile up. Hosting decides whether that is supported: Claude Sonnet 4.6 appears in the list for Foundry hosted on Anthropic and is absent from the list for Foundry hosted on Azure. The same gap applies to Claude Opus 4.6, Claude Opus 4.7, Claude Opus 5.6 and versions 5, 5.1 and 5.2 of both Claude Fable and Claude Mythos. These lists belong to threshold compaction, a Messages API beta on both variants.